**Q: I'm a paralegal, not an attorney. When the corporate-legal plugin asks who's using it, I have to pick one of the non-lawyer options, correct?**

Not if you work as a legal professional. Part 0 of the cold-start interview in Anthropic's corporate-legal plugin asks who will use the plugin day to day and offers three answers. The first, "Lawyer or legal professional," covers an attorney, paralegal or legal ops working under attorney oversight, so paralegals are named there. The second is a non-lawyer with attorney access, such as a founder, business lead, contracts manager, HR or procurement person who can consult an in-house or outside attorney. The third is a non-lawyer without regular attorney access, meaning someone handling the matter themselves.